**Q: I typed `/config` at claude.ai/code expecting to tweak this session's settings like I do locally. It took me to a settings page instead. What's the right way?**

That's the expected behavior: in the browser at claude.ai/code, `/config` brings up **Settings > Code**. For a Claude Code cloud session, the way to change a setting is through the cloud environment, the saved configuration holding network access, environment variables, and setup scripts. Add an environment variable to that environment. There's a second route if your session is one that reads the repository's `.claude/settings.json`: commit the settings key to that file. That option depends on the session actually loading the file, so use it only where that's the case.